Common Room's roi-attribution skill, part of the Common Room plugin for Claude, is intended for questions about return on investment and attribution. Its description lists "did Common Room source or influence this pipeline", the impact of a play or a rep on deals, and QBR/EBR value reports as cases it covers. A question that concerns activity alone is directed to a different skill, manager-report.